Keeping the judge of a piece of work away from the choices made while building it is the reason Claude Managed Agents (beta) evaluates outcomes in a separate context window. An outcome is a target result paired with a rubric of criteria, and the main agent's implementation decisions should not color the score. Developers write no setup code for this evaluator, because defining the outcome makes the harness provision it automatically. It is called the grader.